**What shape does the artifact analytics data come in, and can I slice it by team or by person?**

By default, the Claude API's beta Get Artifact Activity endpoint (`GET /v1/organizations/analytics/artifacts`) gives you the full (`artifact_type`, `is_shared`) cube for your organization. "Cube" means that the day's activity is tabulated across two dimensions together: the artifact's MIME type and whether it is shared.

Two query parameters let you slice further. `group_by[]` breaks the cube out per product, per member or per RBAC group, using the values `product`, `user_id` and `rbac_group_id`. `filter[]` narrows the scope of what is counted. For a per-person view, add `group_by[]=user_id`. For a per-group view, add `group_by[]=rbac_group_id`. To look at a single group only, use `filter[]=rbac_group_id:{id}`.